Which products come back most often, what the return rate is, how refunds and exchanges look, and how things trend over time are all questions that a Redo merchant might put to Claude about their store. Requests like these, together with custom reports and requests to save, schedule or export, are assigned to a single skill in the Redo plugin for Claude. That skill is `redo-analytics`.